**The feedback loop in the evaluator-optimizer**

In the evaluator-optimizer, a workflow pattern used when building with Claude, a Producer creates output and a Grader evaluates it against criteria. The feedback loop begins when the Grader rejects the output: its feedback goes back to the Producer for improvement. The Producer then submits again, and the cycle continues until the Grader accepts the output. Acceptance by the Grader is what ends the loop.